**If I remove my encryption key from Claude, am I destroying the key itself?**

No. With customer-managed encryption keys (CMEK), two separate things exist. The encryption key lives in your own key management service (KMS), and Claude keeps only a record that points to that key.

Because of this split, deleting the key in your KMS and deleting the key's record in Claude are different actions. Deleting the key in the KMS leaves Anthropic unable to recover the data it protects. Deleting the record in Claude removes the pointer, and it is allowed only while no workspace, archived or otherwise, uses the key. Check which of the two you are about to delete before you confirm.